# Troubleshooting: a Claude Code background session has no process

**Symptom.** A background session's entry in `claude agents --json` has no `pid` or `status`, or the session isn't listed.

**First check.** `pid` and `status` (`busy`, `waiting` or `idle`) appear only while the process is alive, so their absence means it has exited. A completed session drops out of the default list. Bring it back with `--all`, and drop or correct `--cwd <path>`, which hides sessions started outside that directory:

```bash
claude agents --json --all
```

The supervisor is the background service that hosts these sessions. Work through the causes below.

**Cause 1: it sat idle.** A session that was finished or waiting for your next message, and unattached for an hour or longer, can have its process stopped to free resources. Nothing is lost from the conversation, which stays on disk and resumes when you attach or reply. To prevent the stop, pin the session with `Ctrl+T`.

**Cause 2: the process exited unexpectedly.** A running supervisor can restart it. One exception applies: if you backgrounded the session with `←` or `/background` and then ran `kill` on it, the supervisor doesn't bring it back. Open agent view with `claude agents` (research preview), select the row and press `Enter` to restart it yourself.

**Cause 3: the supervisor stopped.** This can happen when its process is ended from outside Claude Code. On macOS and Linux, sessions stop unless a new supervisor connects within about a minute. Running `claude agents` in your shell starts one.

**Finding the conversation.** When set, an entry's `sessionId` holds the full session UUID, which `claude --resume` accepts. The `name` field also appears when set; for an unnamed interactive session, Claude Code assigns it.